An operator for a pet-boarding booking assistant has just edited `docker-compose.yml` to give `cma-server` a 10 GiB memory limit. Her shell still holds exported variables from earlier testing, and customers are mid-conversation with the self-hosted Claude Managed Agents server.

Both details call for a pause. She first waits until sessions go idle and their sandboxes stop, because acting earlier can interrupt sessions or lose unsaved memories. She then opens a terminal in which no `ANTHROPIC_`, `CMA_`, `SSL_CERT_`, or proxy variables are set, and recreates the container:

```bash
docker compose up -d --force-recreate cma-server
```

The command needs the same `COMPOSE_FILE` value or `-f` options that started the stack. Last, she checks that this command shows `healthy`:

```bash
docker compose ps cma-server
```